`multi_file_format` is the single query parameter of the Compliance API's Download Code Artifact Content endpoint, `GET /v1/compliance/apps/code/artifacts/{artifact_id}/content`. It is an optional string, and `zip` is the only value it has. Setting it lets the endpoint return a ZIP archive. Although the parameter is optional in general, a Claude Doc or a Claude Sheet cannot be downloaded without it.

```
GET /v1/compliance/apps/code/artifacts/{artifact_id}/content?multi_file_format=zip
```